**Reusing an existing Entra identity provider in AWS**

An AWS account may already hold an OIDC provider for the organization's Entra issuer when an admin sets up the Claude Office add-in for Bedrock. That provider can be used as it stands, provided any missing client ID is added through `aws iam add-client-id-to-open-id-connect-provider`. Its ARN is built from the account and issuer alone:

```bash
PROVIDER_ARN="arn:aws:iam::${ACCOUNT}:oidc-provider/${ISSUER}"
```

The sign of this situation is `create-open-id-connect-provider` failing with `EntityAlreadyExists`, which the claude-for-msft-365-install setup wizard treats as harmless.